The vidIQ connector for Claude reaches beyond YouTube to Instagram and TikTok. It can discover public Instagram profiles and reels, and it can search outlier content and creators on both Instagram and TikTok. Its Claude marketplace listing adds a note on data origin: the Instagram and TikTok data comes from a mix of third-party sources and vidIQ's own first-party collection, and Instagram data is not sourced through Meta's official API.